lemlist's entry in the Claude marketplace lists ten tools under the heading "Tools". In the alphabetical order used on the page, they are `create_campaign_with_sequence`, `get_campaign_details`, `get_campaign_sequences`, `get_inbox_conversations`, `get_lemleads_filters`, `get_settings`, `lemleads_search`, `load_skill`, `push_leads_to_contacts` and `search_help_center`. The listing gives the tools by name only, without a description for each one.